**Q: Our support bot on Claude Opus 4.7 gets new rules halfway through a ticket, for example after an escalation. We rewrite the earlier history with the new rules baked in. Is there a better pattern on Claude Fable 5.2?**

There is: send a mid-conversation system message, which delivers the updated instructions partway through the conversation. For code from Claude Opus 4.7 or earlier, it replaces rebuilding the history to update instructions. On Claude Fable 5.2, editing earlier turns invalidates thinking blocks, so code that builds the `messages` array itself should keep the history append-only.

The same migration group has one more step. If your requests carry any context-window beta header, remove it before you move to `claude-fable-5-2`.